**Is `$e->type` on the Claude PHP SDK's `APIStatusException` already a string? I wrote `$e->type === 'overloaded_error'`.**

The string sits one step further in. Read it as `$e->type?->value`, where `?->` is PHP's nullsafe operator: when `type` is null, the whole expression yields null. Compare that result with the error name:

```php
try {
    $client->messages->create(...);
} catch (\Anthropic\Core\Exceptions\APIStatusException $e) {
    $kind = $e->type?->value;
    if ($kind === 'overloaded_error') {
        echo "Claude API is overloaded\n";
    } elseif ($kind === 'rate_limit_error') {
        echo "Rate limit reached\n";
    } else {
        echo "Other API error\n";
    }
}
```

Keep the final branch. `"rate_limit_error"` and `"overloaded_error"` are two examples of the strings that the Claude API can return, and other error types exist.